**Worked example: localized search and a confirmed write tool**

A team manages a Managed Agents agent on Amazon Bedrock through the `anthropic_beta_bedrock_agent` resource of the Anthropic Terraform provider. It wants search results localized to Los Angeles with no prompts for approval, and it wants confirmation before calls to the `write` tool. Both settings belong under `tools.agent_toolset_20260401.configs`.

The search fragment looks like this:

```terraform
web_search = {
  enabled           = true
  permission_policy = { always_allow = {} }
  user_location = {
    city     = "Los Angeles"
    country  = "US"
    region   = "California"
    timezone = "America/Los_Angeles"
  }
}
```

`user_location` supplies an approximate location for localizing results. All four of its string fields are optional: a city name, an uppercase two-letter ISO 3166-1 country code, a region or state name and an IANA timezone identifier. The `permission_policy` attribute determines whether calls are auto-approved or need confirmation. Web search offers `always_allow`, `always_ask` and `auto`, and since none of them has nested attributes, the chosen one appears as an empty object.

The write fragment is shorter:

```terraform
write = {
  enabled           = true
  permission_policy = { always_ask = {} }
}
```

These two attributes are everything that the `write` block accepts, and both are optional.

In each fragment, `enabled = true` makes the tool available to Claude. This Boolean overrides the toolset's `default_config` setting, so both tools stay on even if `default_config` has `enabled` set to false.